An office manager asks Claude to tidy a shared folder from the Claude tab of Claude Desktop, in **Manual** mode. One shell command never runs, and no approval prompt appears. Her company uses Claude Desktop on 3P through Amazon Bedrock Mantle.

The provider's review is a likely cause. In Claude Desktop 19.39161.1 or later, a Manual mode session in the Claude tab asks the inference provider to review Claude's shell commands. When that review flags a command, the command doesn't run, and Claude doesn't ask the user about it. No Claude Desktop setting turns the review off.

The main conversation skips this review on earlier models: the Claude 3 models (including 3.5 and 3.7), Claude Opus 4 and 4.1, and Claude Sonnet 4 and 4.5. There, the `builtinToolPolicy` setting decides on every command.